Halfway through drafting, a study coordinator reaches a heading that has nothing to do with her trial. Cutting it would shorten the document, and she would also like to move two other parts closer to the front.

The clinical trial protocol template in the clinical-trial-protocol skill, found in Anthropic's anthropics/healthcare repository, advises against both edits. Its instructions say that it is important to incorporate all sections of the template into the protocol and to do so in the same order. When a particular section is not applicable to the trial, the writer still includes it and indicates that it is not applicable.

The coordinator keeps the heading, marks it as not applicable, and leaves the other parts where they were. The template's preface says that a common protocol structure and organization will facilitate protocol review by oversight entities.